**Reading a symptom: repeated attempts on a long reply**

Suppose that an agent on a self-hosted Claude Managed Agents server answers brief questions normally but fails whenever it's asked to write a lengthy report. The server calls the model through a model gateway, and replies stream. The operator notices several attempts before the turn finally fails.

Buffering explains this pattern. A gateway that buffers holds the reply back instead of passing it along as it arrives. The server has a limit for this situation, `limits.stream_idle_timeout`, set to 5 minutes by default. Once buffering holds a reply past that limit, the server retries, and it keeps retrying until the turn fails. Each of those attempts might be billed, so one failed report can cost more than a single model call.

The first remedy is in the gateway: turn its buffering off. When the operator has no way to do that, the alternative is to turn off streaming on the server. That route requires the `gateway` provider and read timeouts, on the gateway and its proxies, that match `limits.model_call_timeout`.

The operator should confirm that replies really stream before touching buffering, since the same symptom points elsewhere when they don't:

| Replies | What to fix when only long replies fail |
| --- | --- |
| Streamed | Buffering in the model gateway |
| Not streamed | Read timeouts of the gateway and its proxies |

In the case described here, the first row applies, and turning off buffering lets the server keep streaming.